A nurse who coordinates studies at a kidney clinic is asked to check whether a new protocol describes the illness fully enough. She has no checklist to compare it with.

One exists in the clinical-trial-protocol skill from Anthropic's healthcare plugin. Subsection A of the protocol's Background (Section 2.2) is the Disease/Condition Overview, about 50 lines long, and Claude is told to cover five things in it:

- The disease's definition, classification and pathophysiology
- Its natural history and progression
- Epidemiology: prevalence, incidence, demographics and risk factors, with sources cited from the skill's Step 1 research
- Disease burden: mortality rates, morbidity, quality-of-life impact and economic costs
- Diagnosis: diagnostic criteria, staging systems and biomarkers

She can hold the draft against those five items. A version that describes the biology but omits economic costs or staging systems falls short of what the skill specifies.